A travel-itinerary agent lets its main model consult a second model for advice, and the developer prints that advice into a debug log. The agent runs on Claude Opus 4.7 and is due to move to Claude Opus 5.6.

This arrangement is the advisor tool, and the model named in it is the advisor. When Messages API code migrates to Claude Opus 5.6 from Claude Opus 4.8, 4.7, 4.6, or Claude Sonnet 5, the advisor must be a supported one, and the advice comes back encrypted. The developer should check the named advisor and stop expecting readable advice in the log.

A different step applies from Claude Sonnet 5.5 or Claude Sonnet 5.6: replace any Sonnet model named as an advisor or as a fallback, the model that retries a refused request. The permitted fallbacks for Claude Opus 5.6 are `claude-opus-5-5`, `claude-opus-5`, and `claude-opus-4-8`.